**Engineering memo: one Go service, several platforms, long MCP conversations**

Our Go service holds multi-turn conversations with Claude and uses the MCP connector (beta), through which Claude calls tools on a remote MCP server from the Messages API. This memo records what each deployment has to send.

**Enabling the connector.** In the Go SDK, the typed constant for the connector is `anthropic.AnthropicBetaMCPClient2025_11_20`. Any remaining use of the `...2025_04_04` constant should be replaced, because that one is deprecated.

**The risk.** We do not control when a server's tools change. On Claude Opus 5.6, Claude Sonnet 5.6, Claude Fable 5.2 and Claude Mythos 5.2, such a change counts as editing the history, and the next request of a running conversation can get a 400. The handling depends on the platform.

| Platform | What to send |
|---|---|
| Claude API | Beta `mcp-client-2026-09-15` |
| Claude Models on Google Cloud (Anthropic managed) | Beta `mcp-client-2026-09-15` |
| Any other platform | `thinking.block_binding.prefix_mismatch_behavior: "drop_block"` |

**First two rows.** The `mcp-client-2026-09-15` beta pins the tool list. It takes the place of `mcp-client-2025-11-20` and must be on every request. Assistant messages then contain `mcp_tool_listing` blocks, and we send those messages back with nothing altered or removed. Code that takes `content[0]` as the answer has to step over these blocks.

**Last row.** The `drop_block` setting needs beta `thinking-binding-controls-2026-08-01`, so it applies only where the platform offers that beta. Its effect is to drop the thinking blocks that the tool change affected.